"Grade in a fresh context" is step four of the replay protocol in Anthropic's On-Call Kit (`eval/replay.md`). The session that produced a diagnosis never grades it, because it believed the diagnosis when it wrote it. Grading happens in a separate session or subagent that receives only three things: the blinded input (what was knowable at detection time), the diagnosis as posted, and what actually happened. The grader is prompted skeptically ("find the reason this grade should be lower"), and a human confirms the final grades.